**La Quinta and Ramada are Wyndham's economy brands, right?**

Not in the way the Wyndham Hotels and Resorts listing in the Claude marketplace sorts them. That listing places La Quinta and Ramada in the midscale group. It names example brands in three tiers:

- Economy: Super 8, Days Inn, Microtel and Travelodge.
- Midscale: La Quinta, Baymont, Ramada and Wingate.
- Upscale: Wyndham, Wyndham Grand, Dolce and Registry Collection Hotels.

The listing introduces each group with "like," so these names are examples of each tier. It describes the set as brands for every travel preference and budget.